A marketing lead at a logistics company wants one conference handout, built as a Claude artifact, to be open to anyone with its link. The company's Claude Enterprise organization keeps link sharing switched off, and the Owner, Tomás, doesn't want to change that for everyone. On Team and Enterprise plans he can make a single exception while External sharing stays off:

1. Go to Organization settings > Artifacts.
2. Find the handout under Published artifacts.
3. Open its menu and select "Allow external sharing."
4. Confirm by selecting "Allow external sharing."

If the handout isn't in the list, the marketing lead has a step to do first. An artifact appears under Published artifacts only once it is already shared with the organization or with invited people.